The Claude Code Analytics API has two timing rules, and both involve one hour. First, Claude Code activity typically appears within 1 hour after the user completes it; that figure is typical, not guaranteed. Second, responses include only data older than 1 hour. The cutoff exists so that pagination results remain consistent when a client follows `next_page` cursors through a multi-page response.